Gloria sells custom signage. She has just received her prospects in ranked order with talking points, and her next worry is practical: the list does nothing unless she sets aside time to phone these people.

The lead-triage skill in Anthropic's Small Business plugin ends by pointing to that kind of step. It tells Claude to close with one line on what the triage produced, followed by the most relevant next step and its trigger phrase, the words the owner says to start it. Usually that step is "call list" (`/call-list`), which adds calendar blocks around the ranking.

The work is divided between the two. Lead-triage ranks leads, drafts follow-ups, and proposes times, while a request for a call list with time blocked on the calendar routes to `/call-list`. Gloria can take up the offer by saying "call list".